At a university research lab, every staff member already reaches AWS under a personal identity. Tomás, the lab's administrator, wants Claude Desktop to work the same way, with each researcher signing in as themselves, and he is deciding between two Amazon options.

The standard Amazon Bedrock provider is the one that fits. In Claude Desktop on 3P, the third-party inference setup of the app, the Bedrock Mantle provider (Amazon Bedrock's Anthropic-native API surface) accepts a bearer token and nothing else. It has no in-app AWS sign-in and no support for named profiles. A deployment that needs per-user IAM Identity Center authentication should use the standard Amazon Bedrock provider instead of Mantle. Tomás would choose Mantle only if token authentication suited the lab, with the token either set in `inferenceBedrockBearerToken` or printed at runtime by a credential helper.